`client.organization.plugins.list` is the Python SDK method that lists plugins through the Plugins API, which is available to Claude Enterprise organizations only. Passing `owner_type="organization"` returns the plugins in the organization's own marketplaces, newest first. The `limit` argument sets the page size, not the total, because iterating over the result fetches further pages automatically. This example reads an Enterprise Admin API key from the `ANTHROPIC_API_KEY` environment variable.

```python
client = anthropic.Anthropic()

plugins = client.organization.plugins.list(owner_type="organization", limit=20)

# Automatically fetches more pages as needed.
for plugin in plugins:
    print(f"{plugin.id}: {plugin.name}")
```